**After I delete a group's Claude Code managed settings, I assume I still have to take the group out of `rbac_group_order` myself. Right?**

No, the delete takes care of that. In the Claude Code Managed Settings API (in beta, for Claude Enterprise organizations only), a call to `DELETE /v1/organizations/claude_code/managed_settings/rbac_groups/{rbac_group_id}` has two effects. It deletes the RBAC Group's Claude Code managed settings, and it removes that group from `rbac_group_order`. Plan for the second effect as well as the first: once the delete succeeds, the group is no longer listed in `rbac_group_order`, so no follow-up removal is needed.